**`Claude Code ... or later is required for your organization`**

This is the organization-wide wording of the `claude_code_version_too_old` error in Claude Code:

```text
API Error: 400 Claude Code 2.1.285 or later is required for your organization. You're on 2.1.240. Run 'claude update', or update the Claude desktop app, to continue. If your IT team manages updates, ask them for 2.1.285 or later.
```

Update Claude Code before continuing. An earlier version of this message read `Claude Code ... is older than the minimum version required by your organization's policy`, and it is handled with the same steps.